A founder whose agent relies on a mocked connector needs to know that it is mocked and how to make it real. For that reason Claude is instructed to explain which mock it picked (outbox or custom-tool) and its reason, and to record three things: the MCP server, the vault credential type and the gate. In Anthropic's launch-your-agent skill for Claude Code, which builds on Claude Managed Agents, that swap-to-real route is written into NEXT-DIRECTIONS.